In-memory KV cache representations and cryptographic hashes are what a cached Claude prompt prefix leaves behind, and only until the cache's time to live (TTL) runs out, after which they are promptly deleted. The prompt text and the model's outputs are not stored. This handling accompanies the status of prompt caching as a feature eligible for zero data retention (ZDR). Covered Models are the exception to watch, since restrictions apply to them.